**Handing Claude Code hours of work and walking away**

Assigning hours of work to Claude Code, leaving it alone, and later reviewing the outcome with confidence is a skill that can be learned. It involves handing work off to hands-off and scheduled runs, then verifying what came back when no one was watching. Claude Academy names this ability as the aim of its course Claude Code in Action.